Letting the compiler check a member name is faster than dumping the members of the Anthropic C# SDK for the Claude API with reflection. A reflection probe started by `dotnet run` has a first compile so slow that many environments push it to the background, trapping the developer in a polling loop. The quicker route greps the DLL's text for a term and then builds code with the result. A mistaken member is reported in seconds as `error CS1061: 'X' does not contain a definition for 'Y'`. Snake_case wire field names will not appear in this search.

```bash
strings ~/.nuget/packages/anthropic/*/lib/*/Anthropic.dll | grep -i websearch
```